Enterprise Frontier Safeguards (EFS) comes with a scope limit and a contractual basis. Its scope is the organization's internal use of Claude, and it widens to the company's own customers only when Anthropic approves the company to offer EFS to them. Its basis is the customer's agreement with Anthropic, examples being the Internal use only terms, the Commercial Terms of Service and the Service Specific Terms. EFS is in beta.